**Three model additions to Anthropic's Python SDK in the second half of 2025**

Between August and November 2025, three releases of Anthropic's Python SDK each introduced a Claude model. The release of 2025-08-05, numbered 0.61.0, brought `claude-opus-4-1-20250805`. On 2025-09-29, release 0.69.0 brought Claude Sonnet 4.5. The last of the three, 0.75.0 from 2025-11-24, brought Claude Opus 4.5. A developer checking which library release first knew Claude Opus 4.5 should look to 0.75.0, and for Claude Sonnet 4.5 to 0.69.0.